Turning on prompt caching or moving Claude API work to batch processing can proceed on a lighter check than a change that trades intelligence for cost. For the first kind, called free wins, it is enough of a gate that the developer looks over the outputs personally when no other check exists. For the second kind, called tradeoffs, that inspection never suffices. This is the limit that the `/claude-api cost-optimize` workflow places on manual review.